**I read about exception classes for specific Claude API errors, but my installed SDK doesn't seem to have them. What gives?**

Most likely your SDK version predates the feature. Error codes were added to the SDK on November 4, 2026, and using them required updating to the latest version.

After the update, every API error carried three things from the API: the error code, the message, and the details. Each error code also had its own exception class, which let you handle one cause of an error without parsing the response body. Go was the exception to that pattern. In the Go SDK, each error code was a constant, so Go developers should look for constants and not for classes.